Retention configuration, set for an organization or a workspace, decides whether Fable 5/5.1/5.2 and Mythos 5/5.1/5.2 can be called at all through the Claude API. These models require 30 days of data retention. Under any shorter setting, zero data retention (ZDR) included, every request returns `400 invalid_request_error` with the message "In order to access this model, your organization or workspace must have data retention enabled." The validity of the payload makes no difference. ZDR is possible with these models only when Anthropic has expressly authorized it, so inspect this setting before the request body.